**Finding decided precedents by embedding**

To give a Claude Managed Agent the nearest already-decided cases for a query vector `qvec`, MongoDB Atlas needs a `$vectorSearch` stage that searches the `embedding` path and filters on `status`. This Python stage does so, considering at least 50 candidates, or ten per requested result when that is larger, unless the caller supplies `candidates`:

```python
{"$vectorSearch": {
    "index": vector_index,
    "path": "embedding",
    "queryVector": qvec,
    "numCandidates": candidates or max(50, limit * 10),
    "limit": limit,
    "filter": {"status": {"$in": list(status_in)}},
}}
```

With a `$project` stage after it and `status_in` defaulting to decided statuses, this is the output of `build_vector_pipeline` in the Claude Cookbook's MongoDB Atlas recipe.